The claude.ai connector list, which holds the MCP servers added to your claude.ai account, is fetched by Claude Code when a session starts under a claude.ai subscription login. Should a temporary network problem block that fetch, Claude Code tries again in the background, up to three times, and the connectors show up as soon as one attempt gets through. Restarting Claude Code triggers a fresh fetch when the retries haven't produced the list.